**Parameters that `computer_toolset_20260801` refuses**

`name`, `display_width_px`, `display_height_px`, `display_number` and `enable_zoom` come from earlier versions of Claude's computer use tool. Including any one of them in a `computer_toolset_20260801` entry makes the request return an `invalid_request_error`. Each has a reason. The toolset version fixes the member names, so `name` has no role. Coordinates are always in the pixel space of the screenshots your application returns, which rules out the three display parameters. Zoom is a member tool switched through `configs`, in place of `enable_zoom`.